Before running someone else's container setup inside her project folder, the maker of a knitting-pattern app wants a list of which local files get shared with the containers and whether they are mounted as writable.

For the MCP tunnels quickstart on Claude Platform (research preview), which connects Claude to a private MCP server, the list has three entries in `docker-compose.yaml`. Each ends in `:ro`, meaning read-only.

```yaml
mcp-proxy:
  volumes:
    - ./config/mcp-proxy.yaml:/etc/mcp-gateway/config.yaml:ro
    - ./data:/data:ro

hello-mcp:
  volumes:
    - ./hello_server.py:/app/hello_server.py:ro
```

The `mcp-proxy` service sees its config at `/etc/mcp-gateway/config.yaml` and the certificate folder at `/data`. The sample server `hello-mcp` sees its script at `/app/hello_server.py`. The third service, `cloudflared`, declares no volumes.